**Checking whether a tool call succeeded, and who started it**

Whether a tool call succeeded appears in the `success` field of a `tool_call_complete` event, next to `output_size`. The agent and tool involved appear as `agent_id` and `tool_name` in a `tool_call_start` event.

```json
{"event":"tool_call_complete","success":true,"output_size":15234}
```

Such JSON lines are stored in `tool_calls.jsonl`. For reading by eye, entries naming an agent and a tool, like `[RESEARCHER-1] → WebSearch`, are followed by the input:

```
[DATA-ANALYST-1] → Bash
    Input: python matplotlib chart generation
```

That readable format belongs to `transcript.txt`. Both logs come from the Multi-Agent Research System, the Claude Agent SDK's Python `research-agent` demo in the `anthropics/claude-agent-sdk-demos` repository.